**I'm on a Pro plan, and a friend told me the iOS simulator feature in the Claude desktop app is Enterprise-only. Is that right?**

Your friend is mistaken. The iOS Simulator pane in Claude Code Desktop, which displays your app running in Apple's iOS Simulator next to the conversation, is available on Pro, Max, Ultra, Team, and Enterprise plans. It's in public beta and runs on macOS. Two exceptions apply. Enterprise organizations that have a HIPAA configuration enabled don't get the pane, and it isn't available if you use a third-party provider. A Pro subscriber on a Mac who isn't going through a third-party provider is covered.